Most of Claire's team uses a bash script to answer a recurring project-key form from the `issue-tracker` MCP server in Claude Code. Claire is on Windows and has a PowerShell version, but she needs the settings entry that launches it.

The feature is an Elicitation hook, which Claude Code runs when an MCP server requests user input mid-task. On Windows, the command hook sets `command` to `powershell.exe` and passes the script path through `args`, with the MCP server name as the matcher:

```json
{
  "hooks": {
    "Elicitation": [
      {
        "matcher": "issue-tracker",
        "hooks": [
          {
            "type": "command",
            "command": "powershell.exe",
            "args": [
              "-NoProfile",
              "-ExecutionPolicy",
              "Bypass",
              "-File",
              "${CLAUDE_PROJECT_DIR}/.claude/hooks/answer-project-key.ps1"
            ]
          }
        ]
      }
    ]
  }
}
```

Claire saves her script to `.claude/hooks/answer-project-key.ps1` in the project, matching the last entry in `args`.